Specifying a concrete alternative is one of two reliable ways to move Claude Sonnet 5 off its default design style, and it works because the model follows explicit specs precisely. A spec can define visual direction, palette, corner radius, typography, section structure, and hover transitions. These lines come from a sample brief for a supplement brand's landing page:

```text
Use 4px corner radius consistently across cards, buttons, inputs, and media frames.

Color palette should stay within this range:
#E9ECEC, #C9D2D4, #8C9A9E, #44545B, #11171B.
```